**Q: I just took over our Claude Desktop admin work, and I found `desktopHome` in a profile a colleague left behind. What values does it take, and how would I write it in our JSON config instead?**

`desktopHome` is the managed configuration key for the Desktop home setting. It was added in Claude Desktop v2.31226.0 on 2026-10-08, and it is an enum with two values, `standard` and `off`. The bare name `desktopHome` is the MDM key for plist or registry deployment. In JSON for a local file or for bootstrap remote configuration, it keeps its name but goes under `chatSurface`:

```json
{
  "chatSurface": {
    "desktopHome": "off"
  }
}
```

Write `"standard"` in the same place if that is the value you want.